Draft, In-Review, Accepted and Final mark the forward progress of a Model Context Protocol proposal, known as a SEP. Rejected, Withdrawn, Superseded and Dormant are the additional terminal states. Together these eight words are the values that the `Status` header field of a SEP markdown file can take. The list is defined by SEP-1850 (PR-Based SEP Workflow, created 2025-11-20), a Final process proposal that reflects the design at acceptance rather than any subsequent changes to MCP.